**Claude for Small Business: what the plugin is**

Small Business, also called Claude for Small Business, is a plugin listed in the Claude marketplace. It gives small business owners 43 pre-built, ready-to-run workflows for running and growing the business. These workflows operate inside the tools the owner already uses. To start one, the owner either describes the job in plain English or runs a command, and Claude does the work.